Interns at an architecture firm were about to experiment with a Claude-powered tool that drafts material specifications. Their supervisor's only safeguards were a sticky note asking them to go easy on requests and a promise to check the bill often. She wanted real boundaries on spending and on who could do what.

Workspaces in the Developer Console, introduced on September 10, 2024, provided both. They made it possible to set custom spend limits or rate limits and to control access with user roles. The supervisor could create a Workspace for the interns' experiment, set a custom spend limit on it, set a custom rate limit if request volume was the worry, and use user roles to control access.

Workspaces also grouped API keys and tracked usage by project, so the experiment's usage could be followed separately from the firm's other Claude API work.